**Q: My project has a few `.kts` files next to the usual `.kt` ones. I believe Claude Code's kotlin-lsp plugin handles both. Correct?**

Yes. The kotlin-lsp plugin, Anthropic's Kotlin language server plugin for Claude Code in the claude-plugins-official repository, lists exactly two supported extensions: `.kt` and `.kts`. Both kinds of file in your project are therefore covered. For Claude Code to use go-to-definition, find references, hover information, and diagnostics in those Kotlin files, the plugin has to be enabled and the `kotlin-lsp` executable has to be on your `PATH`. No other extensions appear in the plugin's supported list.